The option that a developer at a solar-installation quoting service needs won't let him select it. He's in the Claude Console, trying to have Anthropic store a workspace's data instead of his company's bucket.

His workspace uses customer-owned storage under Enterprise Frontier Safeguards (EFS, in beta), and the option is the **Anthropic managed** card on the workspace's **Data retention** page. When that card can't be selected, the organization's policy for new workspaces has to be changed first.

Before saving, he should know what the choice does. Selecting **Anthropic managed** takes the workspace off EFS, and so does the **Legacy ZDR** (Zero Data Retention) card, which not every workspace lists. The **Anthropic managed** card can also turn Anthropic Human Review back on, which matters if his own team has been reviewing Safety Cases. Open Safety Cases should be answered and closed before the bucket is removed, or Anthropic might not read the response file.